**Q: Do I really need a backup before deleting a Claude Console organization? I figured Anthropic could bring it back whenever I asked.**

Make the backup, because "whenever" is wrong. Deleting a Claude Console organization can't be reversed after seven days. Anthropic's Support team can restore account data within seven days of deletion, but beyond that point there's no undoing it. If a teammate realizes three weeks later that they needed something from the organization, the restore window has already closed. Save any necessary data before the Console Admin starts the deletion. Since the deletion affects all users in the organization and they should be notified anyway, use that notice to ask each of them what they need to keep.